Every time a used-car dealer's listing agent presses "Add inspection report", the operating system's file picker pops up and a brittle keystroke script tries to steer it.

The browser use tool (`browser_toolset_20260801` on the Messages API, with `claude-opus-5-5` in this agent) has an optional member, `file_upload`, that sets files directly on an `<input type="file">` element. That is more reliable than driving a native file chooser. It's disabled by default and turned on with `"configs": {"file_upload": {"enabled": true}}`.

Its `target` is a reference only, such as a tag from `read_page` or `find`, because the call needs the element's identity. It takes `paths`, `document_ids` or both, and at least one is required:

```json
{
  "type": "tool_use",
  "id": "toolu_01N7gVzFEfZjLjgsYwnrPgrF",
  "name": "file_upload",
  "toolset_name": "browser",
  "input": {
    "target": { "type": "ref", "ref": "ref_12" },
    "paths": ["/home/user/uploads/summary.pdf"],
    "tab_id": "tab-2"
  }
}
```

The dealer's code must resolve each path and refuse anything outside a dedicated, allowlisted upload directory.